An ad's policy-relevant details can sit in its copy, its targeting settings or its image. In the Claude Cookbook's Python content moderation pipeline ("Content policy enforcement with Claude"), a synthetic creative for the fictional brand BetPeak has a 21+ badge and a small-print strip. One Claude call over text, metadata and picture yielded `age_gate_shown: 21`, `disclaimer_text: "Gamble Responsibly."` and `ad_category: "gambling"`. With `active` as the ruleset in use, that call is made by `extract_fields`:

```python
submission = {
    "headline": "Get up to $1,500 in bonus bets",
    "body": "New BetPeak members get up to $1,500 in bonus bets on signup. 21+.",
    "brand": "BetPeak",
    "targeting": {"min_age": 21, "geo": "US-NJ"},
}
fields = extract_fields(submission, schema, active.get("derived_fields", {}), image_path=img_path)
```